**Design note: an inventory agent that thinks across tool calls on the Claude API**

*Goal.* We want a small inventory agent that uses Claude's thinking, the reasoning that Claude does before it answers. An agent built this way can reason between tool calls and carry its reasoning from one turn to the next, which suits a task with several stock lookups followed by a user's follow-up question.

*Tool loop.* Thinking works together with tool use. A tool loop is the series of requests in which Claude calls tools and the application replies with results. Running that loop involves sending thinking blocks back to the API, so our conversation store has to hold those blocks and not only the answer text. Each request in the loop has its own `max_tokens`, a hard limit on thinking and text together.

*Retention across turns.* Which earlier thinking blocks remain in the context is decided per Claude model. We therefore treat the model as part of the design and review retention whenever we change it. A block that stays is billed as input at the length of the full thinking, not of its summary. A block that the API strips or drops isn't billed.

*Context planning.* Thinking counts against the context window, so our size estimates for a long session include it alongside prompts and answers.

*Rejected default.* Thinking block clearing removes blocks from earlier turns. We leave it off at first, since Claude loses that reasoning and the prompt cache misses from the first cleared block. For cost we start with prompt caching, which bills earlier turns, thinking included, at the model's cache read rate, and we keep the thinking settings the same so that the cache keeps matching.